**Our webhook endpoint went silent after moving to self-hosted Claude Managed Agents**

*On the hosted service we got notified about session activity by webhook. Since migrating to our own server, nothing arrives. Did I miss a configuration step?*

You didn't miss a step. Webhook notifications aren't available on a self-hosted Claude Managed Agents server, and it sends no webhooks.

Two mechanisms take their place. To track what a session is doing, follow it on the event stream, which is the same stream that the hosted service uses, so your SDK can already read it. To get work to your workers, have them poll for it. Code that waits on an incoming webhook needs to be reworked around the stream or around polling.